A travel booking company's Claude organization can't add things to its Slack configurations through code. Its cleanup script dropped two plugins successfully, then failed when it edited a domain entry to block access. The developer expected a tightening to pass like a removal.

The Claude Tag API (beta, Claude Enterprise organizations only) classifies Bundle requests from restricted organizations in three ways:

* Replacing repositories or plugins is judged by whether the request adds or only removes.
* Adding or updating a credential or domain entry always counts as adding, even when it narrows or blocks access.
* Deleting a credential or domain entry isn't prevented by these restrictions, though an organization that uses a customer-managed encryption key (CMEK) can get a `403`.

The plugin change only removed, while the domain edit was an update and counted as an add. If the entry is no longer wanted, deletion remains available.